**In some of my Claude Managed Agents traces the first turn hangs under session creation, and in others it's under an event send. What decides that?**

The Claude API parents each turn under the request that started it. If you pass `initial_events` to `client.beta.sessions.create` in the Python SDK, creation starts the first turn, and the first `anthropic.session.turn` span sits under `anthropic.sessions.create`. Without `initial_events`, the first turn begins at the first `sessions.events.send`, so its span sits under that request instead.

Turn spans are API spans. They reach your backend only after you register an OTLP destination in the Console, and they are available on the Claude API only. OpenTelemetry tracing for Claude is in beta, so these span names can change between versions.